A ski resort copied its working deployment to a second Kubernetes cluster for the winter season so that Claude could keep reaching the lift-status tools. The first cluster installed cleanly, but on the new one the setup step stops with a 403.

For an MCP tunnel in Claude Enterprise, one possible cause is the organization's Claude IP allowlist, if it has one. When an egress address (the address that traffic leaves the network from) is missing from the list, setup fails with 403, or the tunnel client logs `HTTP 403 Forbidden`.

Someone with the Owner or Primary Owner role makes the fix by adding the address. The list needs the egress address of each cluster, host, or forward proxy, so the resort's developer sends the Owner the new cluster's address and checks that any forward proxy's address is listed too.